A product owner at a furniture retailer wants to start collecting customer ratings. Her developer must create a place to store them, bundle the structure for deployment, and give a colleague access in the development environment. He asks what such instructions to a coding agent look like.

Among the example prompts in the Claude plugin marketplace listing for the Microsoft Dataverse plugin, three cover schema, solution and administration tasks:

```
Create a customer feedback table with name, rating, and comment columns
Pull the schema and pack it into a solution
Add a teammate to the sales team on the dev environment
```

The first defines a table and its three columns. The second collects the schema, the structure of the tables, into a solution, which the plugin can deploy across environments. The third is an administration request that names both a team and an environment.